When Claude can't run shell commands in a Cowork (local mode) task in Claude Desktop, check whether the computer's Claude Code managed settings block the `Bash` tool outright. A deny rule that names `Bash` without a pattern, listed under `permissions.deny`, shuts off shell commands in Cowork even if it was written with terminal users in mind. Server-managed settings can't be the cause, since Cowork tasks never receive them, and local rules are ignored when `requireCoworkFullVmSandbox` is `true` in the Claude Desktop policy.